**Developer productivity as business strategy at Money Forward**

Developer productivity counts as a business strategy at Money Forward, in the view of one of its executives, because turning ideas into reliable products faster strengthens the company's competitive position. The reasoning starts from the statement "Speed is our core value and moat" and leads to a vision of AI-assisted development with Claude as an integral teammate in planning, implementation, testing and operations. Anthropic's Claude Code case study attributes these remarks to Tran Ba Vinh Son, Group Company CTO and Manager of MEPAR, the company's engineering productivity AI research initiative.